An integration developer loops over a list of her group's organizations to pull each one's connector asks. Most calls succeed, one fails with 400, and two fail with 404. She needs to know what separates the failures.

Her loop sets `organization_id` on List Connector Requests (`GET /v1/organizations/connector_requests`), the parameter that selects which organization to read. A 400 points to the format: the value is neither a UUID nor an `org_`-prefixed ID. A 404 has three causes tied to this parameter. The organization is not a child of the key's parent organization, or the Connectors API is not available there, or the key may read only its own organization and another was passed.

The Connectors API is in beta and for Claude Enterprise organizations only, excluding those with HIPAA readiness enabled. A missing `anthropic-beta: ce-connectors-2026-09-16` header also returns 404.